A pet supply store already has a shopping assistant built on Claude for commerce, the open-source blueprint for shopping and merchant agents. It handles product search well, but customers keep asking about deliveries and returns, which it does not yet cover. The developer expects to write new instructions, hook up order lookups, and invent some tests by hand.

The blueprint's Claude Code plugin bundles that work into one command:

```
/add-commerce-flow
```

It adds one flow to an existing agent by doing three things: copying the flow's skill, wiring the tools that the skill calls, and writing the flow's first eval cases. A skill in the shopping agent loads on demand and covers one area, and customer care is one of the five. Each run adds a single flow, so the developer runs the command for customer care now and again for any later flow.